**Getting Argo CD to run tunnel setup again**

A full sync is how Argo CD reruns setup for a Claude Enterprise MCP tunnel, once setup is no longer skipped. The order is to turn skipping off, start the full sync, and, for installs that use your own certificate authority (CA), turn skipping on again. The setting is `setup.skip`: use `setup.skip: false` before the sync, and `true` after it in the own-CA case. Keep the `mcp-tunnel` Secret throughout.